The person who manages AWS for a subtitle-translation service works nights, and the developer who administers Claude works days. They want to connect the company's own encryption key without waiting on each other more than necessary.

Customer-managed encryption keys (CMEK) with AWS KMS require only two values to change hands. First, the developer leaves a note with the Anthropic organization ID, the UUID without the `org_` prefix, because whoever creates the key needs it for the key policy.

Second, the AWS colleague replies with the key's ARN, which whoever adds the key in Claude needs. If the key was made in the AWS KMS console, the ARN is copied by opening the key under **Customer managed keys**. If it came from `aws kms create-key`, the value is `KeyMetadata.Arn` in the output. On Claude Platform, the developer pastes it into the **KMS key ARN** field.